Anthropic's Cyber Verification Program (CVP), which adjusts Claude's cyber safeguards for verified security professionals, lets an approved organization extend access to more people with no new application. An admin does the work: in Claude Console, by adding people to the workspace that has the program, and in Claude Enterprise, by adding them to the custom role that has it. The tier's limit caps the total, and each added person must meet the tier's security requirements. Red Team Access and Specialized Access also restrict additions to the team named in the application.